**Testing a customer's Claude token from my laptop with `ant`. Anything to watch for?**

Yes: your own API key. For Claude Platform Linked billing (Claude Platform OAuth, beta), the `ant` CLI takes the customer's OAuth access token from `ANTHROPIC_AUTH_TOKEN`, which you set for the command. Clear `ANTHROPIC_API_KEY` first:

```bash
unset ANTHROPIC_API_KEY
```

If the key is still present, `ant` sends the key in place of the customer's token, and Anthropic can bill you rather than the customer. An Anthropic SDK client that reads its token from `ANTHROPIC_AUTH_TOKEN` behaves the same way, so the rule extends beyond the CLI: unset `ANTHROPIC_API_KEY` anywhere a customer's access token is in use.